A failed move to a new connect token Secret can be undone on a Helm-installed Claude Enterprise MCP tunnel. The sign of failure is new pods that don't become Ready, meaning they haven't connected to Anthropic. Leave the old token active, return your values to the previous Secret name, and apply again. A successful rollout looks different: every old pod is gone and all new ones are Ready. The value that you copy down before editing, and reset during recovery, is `tunnel.connectTokenSecret`.